**I'm building a fake token server for tests. What should it return when an already-replaced refresh token shows up within 30 seconds?**

Model three cases to match Linked billing on Claude Platform OAuth (beta, so the behavior can change):

- First repeat: return a new pair of tokens, and revoke the pair that the app never received. This is how an app recovers a refresh whose answer was lost.
- First repeat of a token that was under 30 seconds old when it was replaced: return `invalid_grant` and keep the connection.
- Any later repeat inside the 30 seconds: return `invalid_grant` and keep the connection.

Recovery works once at most. Add a fourth test for a repeat after 30 seconds, which gets `invalid_grant` and ends the customer's connection.